"Nothing has overflowed, so why shorten anything?" asks the developer of a debate-practice partner. Students argue with it for an hour or more, and every request still fits inside the context window. Yet the rebuttals late in a session feel weaker than the early ones.

Fitting is only one of the reasons to manage history on the Claude API. Response quality degrades as a conversation grows, so a smaller active context has value well before any limit is hit. Compaction addresses this: Claude summarizes the older turns on the server, and the summary replaces them. For this app, compaction on demand (beta) lets the developer send a compaction request at a moment of their choosing, such as between rounds, using the `compact-2026-09-04` beta header and the top-level `compaction` parameter. The returned block then goes first in `messages`, in place of the turns it summarizes.